Developers who host their applications on Vercel and write code in Claude Code can deploy and manage those applications from inside Claude Code itself. The tool that makes this possible appears in the plugin marketplace on claude.com under the name Vercel. Its short description on that listing reads "Build and deploy web apps and agents," and it covers both getting an app deployed and managing it afterward.